**The two tool groups of the Checkout.com MCP, compared**

The Checkout.com plugin in the Claude marketplace, which its listing calls the Checkout.com MCP, comes with 12 listed tools. The prefix on each tool's name shows which of two groups it belongs to, and the groups differ in size.

| Group | Prefix | Number of tools |
|---|---|---|
| Developer documentation | `developer-documentation___` | 8 |
| Payments | `payment-actions___` | 4 |

The larger group holds these eight tools:

- `developer-documentation___api_search`
- `developer-documentation___docs_fetch`
- `developer-documentation___docs_search`
- `developer-documentation___get_operation`
- `developer-documentation___get_schema`
- `developer-documentation___guide`
- `developer-documentation___list_operations`
- `developer-documentation___support_search`

The smaller group holds these four:

- `payment-actions___get_payment_actions`
- `payment-actions___get_payment_details`
- `payment-actions___list_entities`
- `payment-actions___list_processing_channels`

The split mirrors the two kinds of material that the listing says users can reach. On one side, they can explore Checkout.com's documentation and API schemas. On the other, they can look up payment details, payment history, entities and processing channels in their Production account.

The word "actions" in the second prefix should be read alongside a condition that the listing attaches to the account: Production access is read-only. All four names in that group begin, after the prefix, with either `get_` or `list_`. Two are `get_` tools, for payment actions and payment details, and two are `list_` tools, for entities and processing channels.